Time spent around the Model Context Protocol (MCP) project does not by itself earn a higher role. What counts is meaningful contribution, sound judgment and lasting engagement, a principle called Earned Trust. A contributor is also expected to advance MCP beyond what an employer wants (Alignment With MCP Goals), can progress through more than one kind of work (Multiple Growth Pathways), and is assessed against explicit criteria applied consistently (Transparency). These four principles guide the contributor ladder of SEP-2148, created on 2026-01-15.